**Scheduling and ordering the comparison job**

Running too early would compare against a store that still lacks late-arriving activities, so schedule the job behind the daily Activity Feed re-read. From there, each linked organization (identified by the `uuid` that List organizations returns) gets a single request to the Security posture endpoint. Anything not comparable is set aside, and the remaining stored attestation activities are reduced to one per control, the newest by `created_at`, or none. The outcome per control is a verdict of Match, Expected, or Look into. This sequence is the Compliance API's Security posture daily check.